**Campaign tools in the La Growth Machine extension for Claude: which ones?**

Three of the extension's tools have campaigns in their names:

- `list_campaigns`
- `get_campaign_stats`
- `get_campaign_messages`

They line up with what La Growth Machine, a multichannel sales outreach platform, says Claude can do through the extension, which includes listing campaigns and analyzing performance. Going by the names, the first covers the set of campaigns, the second a campaign's statistics, and the third a campaign's messages. All three appear in the tool list on the extension's Claude marketplace listing.